**Q: Can a helper script call `ant` with my `staging` login while leaving my default profile untouched?**

It can. The `ant` CLI for the Claude API selects a named profile (a saved login) for a single command through either a flag or an environment variable, and neither switches the default:

```sh
ant --profile staging models list
ANTHROPIC_PROFILE=staging ant models list
```

The two forms differ when a stale credential is exported. From `ant` 2.17.0, a profile passed with `--profile` wins over `ANTHROPIC_API_KEY` and `ANTHROPIC_AUTH_TOKEN`, while a profile named through `ANTHROPIC_PROFILE` is still overridden by them. On earlier versions, those variables override both forms, so unset them. Use `ant profile activate <name>` only when you do want to change the default.